**`--defer-shutdown-max-min` and the stop timeout**

`--defer-shutdown-max-min` delays the drain, the graceful shutdown of a Claude Code self-hosted runner, and requires Claude Code v2.1.238 or later. With it set, the stop timeout (how long your supervisor waits after `SIGTERM` before killing the runner) must also cover the time before the drain starts. The runner prints a larger number after its `This runner needs up to` startup line, and that larger number is the one to use. Self-hosted environments are in public beta on the Team and Enterprise plans.